**`retry_status` on `s3_access_denied_error` (Managed Agents on Amazon Bedrock, beta)**

The `retry_status` field tells the client what to do next, and on an `s3_access_denied_error` its value is always `exhausted`. Fix the cause first, then send a new message, which makes the session try its S3 mounts and copies again. Messages that the session already accepted are kept and must not be sent twice. The error can end a running turn with stop reason `retries_exhausted`. A session that is idle when the error arrives keeps its stop reason, and no `session.status_idle` event follows.